A diagnosis that "would have misdirected mitigation or paged wrongly" earns the 🚫 harmful grade in Anthropic's oncall-kit, alongside three others: ✅ for correct, ⚠️ for partially correct and ❌ for wrong. These grades apply to diagnoses Claude writes when replaying past incidents, and the session that wrote them does not grade them. A separate, skeptically prompted session or subagent grades per `eval/replay.md`, and a human confirms. The rule comes from Phase 3 (Validate) of the kit's `oncall-setup` skill.